**`network.tlsTerminate.maxTunnels` in srt**

`network.tlsTerminate.maxTunnels` caps how many CONNECT tunnels Anthropic Sandbox Runtime (srt) TLS-terminates at once. It is an integer from 1 to 65536 with a default of 256. Past the cap a CONNECT receives `503` with `X-Proxy-Error: too-many-tunnels`, and a violation is recorded once per command until half the slots are free again. Idle keep-alive tunnels hold their slot until closed. At the cap, a non-TLS CONNECT such as SSH to a host that would be terminated is refused too. Hosts in `excludeDomains` do not count.